**Full list of `status` values for a security posture control?**

The Compliance API documents 13 for each control returned by `GET /v1/compliance/organizations/{organization_id}/security_posture`:

- `attestation_not_enabled`
- `attested_accepted_risk`
- `attested_completed`
- `descriptive`
- `exceeds_baseline`
- `failed`
- `failed_check_accepted_risk`
- `matches_profile`
- `not_applicable`
- `not_attested`
- `not_evaluated`
- `passed`
- `review`

Each one explains why the control received its `rating`, the overall result. Treat the list as open, because more values can be added later. If a response contains a `status` outside these 13, fall back to the control's `rating` when you count it.